**Choosing when a hook runs: before or after the tool**

Code that must run ahead of a tool call, such as a check that might block it, belongs on the `PreToolUse` event in the Claude Agent SDK. Code that should run once a tool call has completed successfully belongs on `PostToolUse`. Timing is controlled by this choice, which is called the hook's event; a hook is a callback function the SDK invokes when its registered event matches.